Streaming methods in the Anthropic C# SDK return an `IAsyncEnumerable` of response chunks from the Claude API. Code can handle every chunk individually on arrival and does not wait for the complete response. These methods generally correspond to SSE (server-sent events) or JSONL responses. Their names always end in `Streaming`, as in `CreateStreaming`, and the suffix is present even on a method that has no non-streaming counterpart.